Two places held the identifier of a failed Claude API call once Anthropic made a change on August 19, 2025. One was new: the body of the error response, which began to include the identifier directly. The other already existed and continued alongside it, namely the `request-id` header. An error handler could therefore read the request ID from whichever of the two it had at hand.